A developer has changed a few lines in the FHIR connector of the anthropics/healthcare repository and wants to run it, test it and check types. The connector, mcp-server-fhir, provides these commands:

```sh
bun run dev      # node stdio, straight from src/ — no build

bun install      # devDeps, for the two below
bun test         # unit + security tests
bun run check    # tsc --noEmit typecheck (JSDoc types over .mjs)
```

`bun run dev` runs the node stdio server straight from `src/`, since the server itself needs no install or build. `bun install` only fetches the typecheck and test devDependencies. Among them is `@medplum/*`, which stands up a fake FHIR server for the HTTP tests. Once those are in place, `bun test` runs the unit and security tests, and `bun run check` runs a `tsc --noEmit` typecheck of the JSDoc types over the `.mjs` files.